Two machines, with different versions of the code, supplied the test record for the openshell-policy quickstart in claude-quickstarts. On Linux x86-64 with Docker Engine, the current code worked with the real prover and real sandboxes driven through `openshell sandbox exec`; TLS interception on that network meant `make enforce-check` used plain HTTP. An Apple-silicon Mac with Docker Desktop and a containerized gateway hosted the `auto-within-ceiling` demo against the Managed Agents API and the live-session kill switch, both with an earlier version only. These results come from the README's status table.